The Sigma connector, according to its listing in the Claude marketplace, lets users perform detailed analysis using natural language. The listing also says that users can uncover insights without writing SQL, the query language for databases. The analysis runs on data in Sigma, which the connector lets users explore, search, and query directly from the Claude interface.